**I'm writing an MCP client. How do I find out which URI patterns a server offers?**

Those patterns are called resource templates, and in the Model Context Protocol (MCP) specification version 2026-07-28 they have their own method, `resources/templates/list`. The request takes an optional `cursor` parameter:

```json
{
  "jsonrpc": "2.0",
  "id": 3,
  "method": "resources/templates/list",
  "params": {
    "cursor": "optional-cursor-value"
  }
}
```

This example leaves out the `_meta` request metadata for brevity, but every real request MUST include the required `_meta` fields. The fields omitted here are `io.modelcontextprotocol/protocolVersion`, `io.modelcontextprotocol/clientInfo` and `io.modelcontextprotocol/clientCapabilities`. Listing templates supports both pagination and caching.